**Is there an endpoint showing which connectors we've barred members from requesting?**

Yes. The Admin API's Connectors API calls these blocks. `GET /v1/organizations/connector_request_blocks` returns the connectors your organization has blocked from requests, and `GET /v1/organizations/connector_request_blocks/{directory_connector_id}` looks up one, where the placeholder is the block's `directory_connector.id`.

```bash
curl --fail-with-body -sS \
  "https://api.anthropic.com/v1/organizations/connector_request_blocks" \
  -H "x-api-key: $ANTHROPIC_COMPLIANCE_ACCESS_KEY" \
  -H "anthropic-version: 2026-10-21" \
  -H "anthropic-beta: ce-connectors-2026-09-16"
```

The beta header is required on every request. This call uses a Compliance Access Key, which can read blocks if it carries `read:compliance_org_data` and the Compliance API is on. The Connectors API is in beta for Claude Enterprise organizations and is unavailable to those with HIPAA readiness enabled.